**What does the `healthy` flag on an External Storage tell me, and when does it apply?**

An External Storage is Anthropic's Admin API record of your customer-owned bucket for Enterprise Frontier Safeguards (in beta). When its status is `available` or `active`, `status.healthy` says whether the bucket passed its latest check. A value of `false` means it didn't, and the Claude Console shows that as **Failed last check**.

The flag can miss a failure. `healthy` can stay `true` after the bucket stops working, so a `true` value doesn't show that writes succeed right now. To catch a failure, watch for new objects under `slab/`, the folder in your bucket where Sealed Safety Data arrives.